**Extending the minimal plugin**

`minimal-plugin.md`, an example in the plugin-structure skill of Anthropic's plugin-dev plugin, names four ways to add functionality to a minimal Claude Code plugin such as its `hello-world` sample. More commands come from creating more `.md` files in `commands/`. Metadata comes from updating the manifest, `plugin.json`, with version, description and author. Agents come from creating an `agents/` directory that holds agent definitions. Hooks come from creating `hooks/hooks.json`, which is used for event handling.